# How to Sign a Member Out with curl

These steps use the Sign Out User endpoint of the Claude Admin API, which signs a member out of Claude everywhere and is in beta for Claude Enterprise organizations.

**1. Check the key's scope.** In a Claude Enterprise organization, the API key must have the `write:members` scope. A key that lacks it is answered with `403`.

**2. Send the request.** Set `USER_ID` to the member's User ID and send a POST with no body:

```bash
curl https://api.anthropic.com/v1/organizations/users/$USER_ID/sign_out \
    -X POST \
    -H 'Content-Length: 0' \
    -H 'anthropic-version: 2026-10-21' \
    -H 'anthropic-beta: admin-user-sign-out-2026-10-08' \
    -H "Authorization: Bearer $ANTHROPIC_API_KEY"
```

Of the two `anthropic-` headers, only `anthropic-version` is optional. The `anthropic-beta` header must carry `admin-user-sign-out-2026-10-08` on every request, and leaving it out produces a `400`.

**3. Read the response.** Success is a `200` with a `BetaOrganizationUser` object describing the member, for example:

```json
{
  "id": "user_01WxYzAbCdEfGhJkMnPqRsTu",
  "added_at": "2024-10-30T23:58:27.427722Z",
  "email": "user@example.com",
  "name": "Jane Doe",
  "role": "admin",
  "type": "user"
}
```

**4. Decide whether the member should stay out.** Jane Doe is still an `admin` after this call, because signing out leaves a member's role as it was, and she can sign in again right away. Blocking her return takes a separate action: remove her from the organization or, if the organization uses single sign-on, block her in the identity provider.